**Decision guide: does "Building effective human-agent teams (beta)" match your question?**

"Building effective human-agent teams (beta)" is a beta course on Claude Academy. Comparing your question with its list of topics shows whether it fits and where to look.

*You want to know why multiplayer AI deserves attention.* The course addresses this directly. It covers the shift to multiplayer AI and has an entry named "Why multiplayer AI matters".

*You are unsure what separates an agent from an ordinary AI tool.* Two of the course's subjects apply: what makes an agent a teammate, and how a multiplayer agent differs from traditional AI tools.

*You need a picture of a good outcome.* Look for "What a strong human-agent team looks like".

*You are preparing a company or department rather than only yourself.* The later material, starting at "Getting your organization ready", is about organizational readiness and includes an organizational checklist.

*You are looking for first steps.* The lesson "Some practical ways to get started" is the match.

Consider an operations manager who has been asked two things: how a multiplayer agent differs from the AI tools that her staff already use, and what the organization should do to prepare. Both questions fall within this one Claude Academy course, the first under its topics on agents as teammates and the second under the checklist and the getting-started lesson. When she recommends the course to colleagues, she can mention that it is labeled as beta.